Gareth ran the Claude Cookbook vulnerability detection agent (April 2026, Python Claude Agent SDK, `claude-opus-4-7`) on its 45-line practice program and found the threat model thin. His own repository has dozens of parsers, and he wonders which parts of the output matter at that size. On the small target the point is the output's shape, and two parts carry the work forward. The entry-points table is what he would partition across parallel find-agents, the agents that hunt for bugs, on a real repository. It has these columns:

```
| entry_point | description | trust_boundary | reachable_assets |
```

The open-questions list is the handoff from the bootstrap turn, where Claude drafts the model from code, to the interview with the application owner. It holds what code alone can't answer, such as deployment context and blast radius. Gareth needs authorization to assess the repository.